Every morning Tomás opens Claude Code on his web agency's repository and pastes in the same note about which package manager to use and when to run tests. On days he forgets, he has to explain it mid-task.

That note belongs in CLAUDE.md, the file where Claude Code stores project context, conventions and instructions. It loads at session start and stays in every request, which suits "always do X" rules like these:

```markdown
Use pnpm, not npm. Run tests before committing.
```

Claude reads CLAUDE.md files from the working directory and the directories above it, and discovers nested ones as it works with files there. A nested file over its per-file size limit reaches Claude only in part, from the start. Tomás should keep the file under 200 lines and move reference material to skills, which load on demand. Running `/doctor` gives trim proposals for a checked-in CLAUDE.md.